**Q: We alert on `error.type` across all Claude OpenTelemetry spans. Can I expect it on `anthropic.compaction` spans from our Managed Agents sessions too?**

No. `anthropic.compaction` is the span that the Claude API emits when it compacts the context, and it exists for both Messages API requests and Managed Agents sessions. Its `error.type` attribute, a `string`, is limited to the spans for Messages API requests, so an alert keyed on it won't match compaction spans from sessions.

When the attribute is present, it holds the error type of the API request itself, and it is set if that request failed while the compaction was in progress.